**Which tool events need the client's attention in Claude Managed Agents?**

Although Anthropic hosts the agent loop in Claude Managed Agents, the code that reads a session's event stream still has work to do around tools, in two cases.

- A tool call is paused until the client answers. This appears as a tool-use event with `evaluated_permission` set to `ask`, and the reply is `user.tool_confirmation`. An unanswered call waits indefinitely.
- The agent calls a custom tool. This arrives as `agent.custom_tool_use`, and every such event has to be handled as a custom tool call.